**Q: An update said "release verification failed." Am I now running an unverified build of Claude Code? And what about "Auto-update failed"?**

The release that failed the check isn't on your machine as an installed update. When a Claude Code update fails release verification, the update is not installed, and the message says so:

```
Release verification failed for Claude Code <version> (<reason>). The update was not installed.
```

The `<version>` placeholder names the release that failed, and `<reason>` in parentheses gives the cause.

A failed auto-update has its own message, `Auto-update failed · Run claude doctor`. It points to the command to run next in your terminal:

```
claude doctor
```